When a link in a Claude cookbook is broken, a file is missing, the code fails to execute properly, some information is wrong or out of date, or a dependency or setup step is lacking, the right issue type to file is a bug report. That is the use assigned to bug reports by the Issue & Contribution Guidelines of the Claude Cookbooks repository, anthropics/claude-cookbooks.